One line in the configuration for a genealogy-research site is still empty: the client ID. The developer wants visitors to use their Claude accounts on the site, and he has asked a friendly customer whether the value comes from the customer's side.

It comes from his own organization. In Claude Platform OAuth, a product's client ID is provided by its OAuth app, which is the product's registration with Anthropic. An Admin of the developer's own Claude organization creates that app in the Claude Console. If he isn't an Admin, the task goes to a colleague who is, and the resulting client ID fills the empty line.

Claude Platform OAuth is a Beta Service, so endpoints, parameters, and behavior can change, and it might not be suitable for production use.